**The `cma-environment` Secret and key rotation**

`cma-environment` is the Kubernetes Secret that holds the environment key for Claude Managed Agents self-hosted sandboxes installed with the `cma-sandboxes` chart. Rotating the key begins in the Console, where you create a new key for the same environment. Then overwrite the Secret and restart the dispatcher, the only component that reads the key:

```sh
kubectl -n cma create secret generic cma-environment \
  --from-literal=ANTHROPIC_ENVIRONMENT_KEY="$NEW_KEY" \
  --from-literal=ANTHROPIC_ENVIRONMENT_ID="$ENV_ID" \
  --from-literal=ANTHROPIC_BASE_URL="$BASE_URL" \
  --dry-run=client -o yaml | kubectl apply -f -
kubectl -n cma rollout restart deployment/cma-dispatcher
```

Revoke the old key later, after the sessions that started under it have gone idle.